A freelance developer has three clients this quarter: an online candle shop, a small software subscription company, and a dog grooming business that takes appointments on its website. Each one needs the automatic messages that go out after a customer does something, such as buying, signing in or booking. These messages are called transactional emails, and she wants one tool that covers all three kinds of site.

"Transactional Email & Deliverability - Automations.app" is a plugin listed in the Claude marketplace on claude.com. It provides 8 skills for building transactional emails, and its listing names ecommerce, SaaS (software sold as an online service), and service websites as the sites it is meant for. Her candle shop, software company and groomer match those three types. The listing is at https://claude.com/marketplace/plugins/transactional-email-deliverability-automations-app.